Ingrid, a researcher, has spent months building personal skills and a memory file in her home folder. She would like to stop Claude Code from reading outside her analysis project, but she hesitates: her customizations sit outside that project too, and she fears losing them.

She can turn on `permissions.blockReadsOutsideWorkingDirectories` (Claude Code v2.1.257 or later) and keep them. The setting makes Claude's file tools refuse reads outside the working directories, with an exception for files that Claude Code itself needs. Her skills, plugins, rules, agents, commands and the `CLAUDE.md` memory file under `~/.claude/` all stay readable.

```json
{
  "permissions": {
    "blockReadsOutsideWorkingDirectories": true
  }
}
```

Ingrid therefore doesn't need to copy those files into each project. For other outside paths, Claude Code denies `Read`, `Grep`, `Glob` and `LSP` calls and tells Claude to ask her to use `/add-dir`.